**Who is Quantium? I keep seeing the name in Claude customer stories.**

Quantium is an AI and data analytics company headquartered in Australia. It has more than 23 years of experience building AI and data solutions for organizations in retail, consumer, financial services, government and health. The firm designs, builds and deploys AI agents for a portfolio of large-scale enterprise clients. Anthropic lists it as a large professional services company in the Asia Pacific region and published a Claude Enterprise Q&A with Justin Spratt, Quantium's Executive, AI Partnerships, covering how enterprises are deploying Claude, what is blocking them, and how Quantium's own development culture has shifted.